The `org:admin` scope gives an OAuth token access to nearly all Admin API endpoints of a Claude Console organization. Its reach includes the OAuth-only endpoints (service accounts, federation issuers, federation rules) that reject API keys, while an API key covers most endpoints. One place the token does not reach is the Compliance API's Activity Feed, which takes an Admin API key (`sk-ant-admin...`). Organization webhooks add a further condition: a token bound to a workspace other than the Default Workspace can't use them.